A litigation paralegal at a retail chain receives a document demand and recognizes the case name: the chain is a defendant in it. She is unsure whether to open a fresh incoming file.

The subpoena-triage skill in the litigation-legal plugin (Anthropic's claude-for-legal repository) treats this as a party subpoena, one where the company is itself a party. It tells Claude to handle it as discovery in a litigation already being tracked, not as an inbound item, because it should map to an existing matter.

Claude verifies whether the caption matches a matter in the log:

```
~/.claude/plugins/config/claude-for-legal/litigation-legal/matters/_log.yaml
```

If it matches, the subpoena is routed to that matter's workflow and the triage is only informational. The skill hands off a party subpoena in an existing matter to `/matter-briefing [slug]`.